Request logs from a crossword-editing agent, which remembers clues that it has already used, feed a dashboard grouped by URL path. Pavel wants a hover label on each group that states its data handling status, and he needs to know which paths the terms name.

His agent uses memory stores, the beta Claude Managed Agents feature for carrying information across sessions. The data handling terms for Managed Agents memory apply to three endpoints:

- `/v1/agents`
- `/v1/sessions`
- `/v1/environments`

All three get the same label. They are not eligible for HIPAA, a status shared by every Managed Agents sub-feature. They are also not eligible for zero data retention (ZDR), except for self-hosted Managed Agents under Legacy ZDR. Pavel adds a line noting that sessions are stateful resources whose transcripts persist until they are deleted.